A release script at Jonas's publishing company refers to a skill version that no longer seems to exist. He wants a timeline of when versions of that skill were published and when any were taken away.

The Claude Compliance API logs both events in its activity feed. `platform_skill_version_created` is logged when a skill version is created via `POST /v1/skills/{skill_id}/versions`. `platform_skill_version_deleted` is logged when one is deleted via `DELETE /v1/skills/{skill_id}/versions/{version}`. Jonas asks for both types in one request:

```
GET /v1/compliance/activities?activity_types[]=platform_skill_version_created&activity_types[]=platform_skill_version_deleted
```

Both activities carry `skill_id` and `version`, a string holding the version number. By matching those two fields, he can pair the creation of a version with its deletion and see whether the version his script expects was removed. The optional `created_at` field supplies times for his timeline where it is present.